**`org_join_proposal_decided` (Claude Compliance API activity)**

`org_join_proposal_decided` records an approve or reject decision on a proposal for an organization to join a parent organization. The Claude Compliance API lists it through GET `/v1/compliance/activities`. The boolean `approved` gives the outcome. The optional `incoming_organization_uuid` is the UUID of the organization proposed to join, and it is not set on events recorded before the field existed. `incoming_organization_id` (for example "org_01HX...") is deprecated; use `incoming_organization_uuid` instead.